**`<claude-code-hint />` from a shell script**

The `<claude-code-hint />` tag tells Claude Code to offer the user a plugin from an official Anthropic marketplace. A shell script emits it with `printf`, redirected to stderr with `>&2`, when the `CLAUDECODE` variable that Claude Code sets in its commands is non-empty:

```shell
if [ -n "$CLAUDECODE" ]; then
  printf '%s\n' '<claude-code-hint v="1" type="plugin" value="example-cli@claude-plugins-official" />' >&2
fi
```

Put the plugin's official-marketplace name in place of `example-cli`.